# Worked example: finding themes in interview notes with unified Claude

**Setting.** A researcher has five sets of interview notes and an account with the unified Claude experience, in which chat and Claude Cowork share a conversation. That experience is available on Pro, Max, and Ultra plans, and on Team and Enterprise plans where **Chat and Cowork unified** is turned on.

**The request.** She attaches the notes and types in the message box:

> Go through these five interview notes and pull out the top themes, with a quote for each.

**The result.** Claude reads all five notes. Its reply is a list of themes, and each theme is supported by a quote taken from the notes.

**Checking the request against the three recommended details.** A good request gives a desired outcome, a format, and inputs.

| Detail | In this request |
|---|---|
| Desired outcome | The top themes, each with a quote |
| Inputs | The five attached notes |
| Format | Not stated |

To fill the gap, she could add a delivery format such as a Word document, a slide deck, or a message to paste into Slack.

**What the example shows about task size.** Reading five documents and drawing out themes takes more than one step, yet it was requested in one sentence. The unified experience handles a quick question as chat does, and it also takes on more complex work such as research, reports, spreadsheets, and presentations, returning it as finished files that she can edit.